**Q: I merged a prompt caching fix from our Claude API cost review and I'm confident it helps, though nobody signed off on test runs. What status does it get?**

It can't be *applied and measured*. In a Claude API cost-optimization report, that tag is reserved for diffs where the user approved the measurement runs, and confidence does not substitute for them.

Every diff in the proposed changes carries one of three tags. *Applied and measured* means the runs were approved, and the report gives expected versus measured cost per task and says whether the pass rate held. *Proposed* covers a lever whose runs were not approved. *Needs an eval* marks a lever waiting on an eval, as a tradeoff such as lower `effort` can be. With no approved runs, the workflow leaves a fix like yours as a proposal carrying its expected savings.